A former subscriber told a meal-kit company to erase everything about her. The privacy counsel knows that most records are gone and a few must stay, and he needs to explain this clearly.

For this he can use the deletion-request response template in the dsar-response skill, part of Anthropic's claude-for-legal privacy-legal plugin for handling Data Subject Access Requests and related deletion requests. It has three parts. One table lists what was deleted, by category, system and deletion date. A second lists what was retained and why:

```markdown
| Category | Reason | Retained until |
|---|---|---|
| [Transaction records] | Legal obligation (tax record retention, [cite law]) | [date] |
| [Backup snapshots] | Will be deleted on next rotation | [date] |
```

A legal obligation given as a reason carries a citation. The third part states which third-party processors were instructed to delete the data from their systems.